Researchers in the life sciences who use Claude Code can extend Claude's expertise with domain-specific workflows, which are called skills. One collection of such workflows, aimed at life sciences research, is published on GitHub in the repository anthropics/life-sciences. Its README gives the collection the title Life Sciences Marketplace for Claude Code.